Owners and Admins in Claude Enterprise get their permissions directly from the Owner or Admin role. Changing one of them to the "Custom" role, under which permissions come from the organization's custom roles, removes that Owner or Admin access. For this reason, Owners and Admins should be left out of a migration to custom roles unless the intent is to replace their access with custom role permissions.